# How simplified conformance testing worked for MCP SDK maintainers

SEP-1730, the Model Context Protocol (MCP) SDK tiering proposal created on 2025-10-29, needed an automated way to check whether an SDK had a full feature set. A comprehensive conformance testing proposal was still being developed, so SEP-1730 described simplified tests for the interim. They began with server features, because MCP servers far outnumber clients and the vast majority of developers who use SDKs implement servers. The proposal is now Final and historical; consult the current MCP specification for authoritative requirements.

The procedure had three steps.

1. **Build an everything server from a spec.** Maintainers were asked to implement an Example Server for their SDK, similar to the Everything Server. The spec was sketched with four tools:
   - `say_hello` returns simple text.
   - `show_image` returns an image.
   - `tool_with_logging` returns structured output and logs three events: start, process, end.
   - `tool_with_notifications` returns structured output and has two notifications.

   The sketch left the structured output format and the notification contents as placeholders.

2. **Check it into the SDK's repository.** Stored there, the server also works as an example for people who implement servers with that SDK.

3. **Have the Conformance Test Client run against it.** This client holds the test cases. The examples given were executing a "hello world" tool, getting a prompt, getting a completion, getting a resource template and receiving notifications.

The proposal expected that a well defined spec plus the SDK's documentation would make the server easy to implement with the help of any coding agent.